Roughly two seconds pass before a command in the Claude Code extension for VS Code gains an extra action beneath it. A subagent spawned from the main conversation gets the same action without that delay, at the moment Claude begins waiting on it. Under default VS Code behavior, though, the majority of subagents never display it. The action is labeled **Run in background**.